An organization that already runs its own enterprise tooling can connect it to audit logs, usage analytics, and spend tracking for Claude in Microsoft's Office apps. Before rollout, its administrators can also study the security architecture of whichever deployment mode they picked. These options belong to Claude for M365, the add-ins named Claude for Excel, PowerPoint, Word, and Outlook. Deployments on a third-party platform track usage and spend through the cloud provider's billing console and gateway logging instead.